**Did Claude Fable 5 change which projects the Cursor team takes on, or how teammates coordinate?**

Both, according to Anthropic's July 2026 customer story. Claude Fable 5 let Nate Schmidt's team at Cursor pick up shelved rewrites that everyone agreed would be better but nobody could justify spending weeks on, because the model can carry enough of the skeleton. Schmidt said it "lowers the activation energy" for such tasks and lets the team search for a global optimum rather than a local one. On coordination, he now has an agent read his teammate's recent commits and flag conflicts before he touches shared code, so neither person has to stop working to check in.